Java LSP (Eclipse JDT.LS), the Claude Code plugin built on the Eclipse JDT Language Server, includes features for navigating Java code. Its Claude marketplace listing gives three examples: type search, call hierarchy, and code outline. Type search locates Java types, a call hierarchy shows calling relationships between methods, and an outline shows the structure of the code.